Assuming that Claude can fill only flat records, the developer of a print shop's file-checking service makes three calls per upload: one for the verdict, one for the message and one for the problems found. He then joins the results by hand.

One request can cover it. With structured outputs on Claude Platform, a Pydantic model passed as `output_format` to the Python SDK's `client.messages.parse` may mix field kinds:

```python
from pydantic import BaseModel

class Payload(BaseModel):
    message: str

class APIError(BaseModel):
    code: str
    detail: str

class Metadata(BaseModel):
    request_id: str

class APIResponse(BaseModel):
    status: str
    data: Payload
    errors: list[APIError] | None = None
    metadata: Metadata
```

Here `status` is a plain string, `data` and `metadata` are nested objects, and `errors` is a list of nested objects. A default appears on `errors` alone, and it is `None`. The other three fields have no default. A supported model such as `claude-opus-5-6` can take this schema.